**Q: I'm new to the Anthropic Python SDK and heard there's an "effort" setting. Where in the call does it go if I want it low?**

Effort lives inside a dictionary called `output_config`, which you pass to `client.messages.create(...)` next to `model`, `max_tokens` and `messages`. For low effort, the value is `{"effort": "low"}`. Here it is on a positive/negative classification request to Claude Haiku:

```python
simple_response = client.messages.create(
    model="claude-haiku-5-5",
    max_tokens=1024,
    output_config={"effort": "low"},
    messages=[{"role": "user", "content": "Classify this as positive or negative"}]
)
```

Note the nesting: `"effort"` is a key within `output_config`. The example pairs low effort with `claude-haiku-5-5`, the model intended only for simple, speed-critical tasks, and with `max_tokens=1024` as the limit on the response.